A parcel-tracking chatbot has a Python service plus a shell script that on-call staff use for smoke tests. The developer wants one setting to control where Claude requests are sent and is unsure what each half has to change.

Claude Models on Google Cloud (Google managed) has three endpoint types: global, multi-region and regional. In the SDK, the region value given at client creation selects the type:

```python
from anthropic import AnthropicVertex

client = AnthropicVertex(project_id="MY_PROJECT_ID", region="global")
```

`"global"` picks the global endpoint, `"us"` or `"eu"` picks a multi-region endpoint, and a name like `"us-east5"` picks a regional one, which serves only Claude Sonnet 4.6 and earlier models.

The cURL script has no client, so the choice lives in the URL. The endpoint type determines both the host and the `locations` segment. The hosts are `aiplatform.googleapis.com` (global), `aiplatform.us.rep.googleapis.com` or `aiplatform.eu.rep.googleapis.com` (multi-region), and `{region}-aiplatform.googleapis.com` (regional).